**Settings > Admin API keys** in the Claude for Government organization admin portal is where read-only keys for scripts are created:

1. Under **This key can read**, make sure that **Compliance activity feed**, **Usage and cost reports**, or both are selected.
2. Enter a name and click **Create key**.
3. Copy the key, store it somewhere safe, and click **Done**.

The full key is shown only once. If it is lost, create a new key and revoke the old one.